Tomasz is writing a nightly sync job. It compares the add-ons in his repository with the ones that exist in his organization, and his first draft removes anything the job did not create itself.

That cleanup rule is the one Anthropic's documentation for Delete Plugin, in the beta organization Plugins API, warns against: "Do not delete a Plugin only because your pipeline did not create it: a member or an administrator might have added it in claude.ai."

The warning matters because `GET /v1/organizations/plugins` lists Plugins from members' personal plugin marketplaces as well as the organization's own, so unfamiliar entries can be legitimate. And `DELETE /v1/organizations/plugins/{plugin_id}` permanently removes a Plugin with every version it holds. Tomasz should drop the rule that treats "not created by my pipeline" as enough reason to delete.